Hoping to shrink the monthly bill, the developer of a real-estate listing writer hides the reasoning text that Claude Opus 4.6 returns with adaptive thinking. The bill stays the same.

The setting used was `display`, inside the `thinking` field of the Claude Messages API:

```json
"thinking": {"type": "adaptive", "display": "omitted"}
```

`display` decides only which text the thinking blocks hold. What Claude generates, what is billed, and the signature are all unaffected, and the value can change from one request to the next. For lower cost, the control is effort, at `output_config.effort`, which scales down the whole response.

If the developer switches to type `"disabled"`, `display` must be removed, because pairing it with `"disabled"` or `"between_tools"` returns a 400 error. When Claude skips thinking on a request, no thinking block appears under any `display` value.